"Confirm Integration Surface" is the first check in the Meeting SDK Android runbook of the Zoom plugin for Claude. It asks the developer to confirm that the app is a Meeting SDK embed path for Android and not one that uses only the REST `join_url`. The same check notes that wrapper platforms, namely Web, React Native and Electron, require extra runtime and bridge checks.